**What actually makes a Claude Code session "isolated" in a worktree? Is any `--worktree` launch enough?**

Not quite any. A session becomes isolated in two ways: you start it with `--worktree` and without `--tmux`, or Claude moves the session into a worktree with its `EnterWorktree` tool, for instance after you ask it to "work in a worktree". This launch produces an isolated session:

```bash
claude --worktree feature-auth
```

Adding `--tmux` takes the launch outside that rule. While a session is isolated, Claude Code blocks the tool calls caught by three checks: file edits aimed at the main checkout, commands whose working directory is the main checkout or can't be verified to stay outside it, and commands whose text redirects git into the main checkout.